A plugin may appear in Claude Code because it was enabled for your claude.ai account, either by you or by your organization, and Claude Code downloaded it. Two things can leave it off: `defaultEnabled: false` in its manifest where that applies, or a `false` value for its id in a settings file. Your own attempt to disable it does nothing if the organization has marked it as required. The id of such a plugin reads `<name>@synced`.